A new data analyst, Tomás, joins a firm that runs Claude Code through Vertex AI on Google Cloud. On his first morning he wonders whether he has to set up his own Google Cloud command-line credentials before he can start, or whether he can simply sign in with Google.

Claude Code 2.1.340 added Google sign-in to the `/login` command. Two conditions apply: the organization uses Vertex AI, and it is managed in Anthropic's Enterprise Admin Console. When both hold, the Google sign-in is used instead of the user's own gcloud credentials.

Tomás confirms with his admin that the firm is managed in the Enterprise Admin Console. He then starts Claude Code 2.1.340, runs the command below, and signs in with Google:

```
/login
```